**"Start simple": the first best practice for skills in Claude**

"Start simple" is Anthropic's advice for people new to skills in Claude. It means beginning with Anthropic's pre-built skills in order to understand how skills work, and creating custom skills afterward. The pre-built set includes skills for Excel spreadsheets, Word documents, PowerPoint presentations and PDFs. Skills are available on Free, Pro, Max, Ultra, Team and Enterprise plans and require code execution to be enabled.